**Can I save the allowlist with our office range today and add the other networks next week?**

**Answer:** Doing so risks a lockout. Claude's IP allowlisting (beta) applies to the whole organization, and every address missing from the list loses access to the covered endpoints, including the Claude Managed Agents ones for agents, sessions, and vaults, and to the Claude Console.

Do the inventory before anything is saved. Gather the public addresses or ranges that traffic leaves from, both IPv4 and IPv6, for every network your organization uses. Treat home and mobile connections with care, because their addresses can change without notice. Then have an organization admin enter the complete set and save only after all of them are in.